**When did World Wide Technology start with Claude, and who went first?**

February 2026, and the engineers went first. Anthropic's case study of World Wide Technology (WWT) says that by the time the company began using Claude, Claude Opus 4.5 had already changed what WWT's engineers expected from AI-assisted development. WWT built an AI-native engineering summit around it. Marc DeSantis, the Senior Director responsible for WWT's AI Center of Excellence, described that moment this way: "All the things that we've been talking about for the last two years are actually real now." The rest of the company received Claude afterward, in April.